`r.Error.Error` is where the API error sits when `r` is an `anthropic.MessageBatchErroredResult`, the Anthropic Go SDK type for a failed request in the Claude Message Batches API. The repeated name is correct: the error is nested one level down, and it has `Type` and `Message` fields. A `Type` of `"invalid_request_error"` means the request has to be fixed before it is resubmitted.

```go
switch r := result.Result.AsAny().(type) {
case anthropic.MessageBatchErroredResult:
    fmt.Printf("[%s] %s: %s\n", result.CustomID, r.Error.Error.Type, r.Error.Error.Message)
}
```